**A collection that lives in version control**

Kwame, a DevOps engineer, maintains a collection of Claude plugins (packages of skills, connectors and sub-agents) in a Git repository. He has been uploading plugin files by hand and wants to point Claude at the repository instead.

Claude can add a plugin marketplace from a Git repository. In Customize > Plugins, Kwame clicks "Add," selects "Add marketplace" and chooses Add from a repository. He enters a repository URL, or the short form `owner/repo` for GitHub.

Repositories on github.com work, and so do public repositories on gitlab.com and bitbucket.org. If his organization limits which marketplaces can be added, Claude refuses a repository that the organization doesn't allow. In that case Kwame should ask an Owner which sources are permitted.